**How do I install the Claude for Financial Advisors plugin?**

Two commands do it. The first adds Anthropic's GitHub repository, anthropics/claude-for-financial-advisors, as a plugin marketplace, and the second installs the plugin by name:

```
claude plugin marketplace add anthropics/claude-for-financial-advisors
claude plugin install claude-for-financial-advisors
```

Run them in that order. The marketplace command takes the full path with the `anthropics/` prefix, while the install command uses only `claude-for-financial-advisors`. The plugin gives financial advisors ready-to-run workflows for Claude Cowork, and its `/onboarding` skill handles guided first-run setup, learning about the advisor's firm and connecting their tools.